In a bird-identification chat, the developer pairs streamed fragments with finished answers by comparing their first few words. The trick breaks whenever two answers open the same way.

Claude Managed Agents live previews, enabled with `event_deltas[]=agent.message`, need no such guessing. One identifier runs through the whole preview: `event_start.event.id`, the `event_id` on every `event_delta`, and the buffered event's `id` are the same value. In Python, over events parsed from JSON:

```python
if ev["type"] == "event_start":
    previews[ev["event"]["id"]] = {}
elif ev["type"] == "event_delta":
    parts = previews[ev["event_id"]]
    i = ev["delta"]["index"]
    parts[i] = parts.get(i, "") + ev["delta"]["content"]["text"]
elif ev["type"] == "agent.message":
    previews.pop(ev["id"], None)  # show the message's content instead
```

If a turn errors or is interrupted, the buffered message may never arrive, so leftover entries are closed on `span.model_request_end`.